**Q: I assumed skills from my Claude account and Claude Code were totally separate. Do I need to recreate everything for the terminal?**

No. Skills enabled in your Claude settings also load in Claude Code in your terminal, provided you sign in with the same Claude account and run Claude Code v2.1.273 or later. That covers skills you created, skills you turned on, and skills an owner provisioned for your organization.

Two setups are excluded. Skills don't sync when Claude Code is signed in with an API key, and they don't sync when it runs on a cloud provider such as Amazon Bedrock. If your skills are missing, check the version and how you signed in.